**Q: My MCP App's HTML imports `App` from unpkg.com and the import gets blocked. What did I miss?**

Check the `csp` entry on your resource. A host renders an MCP App's HTML in a sandboxed frame, and by default that frame runs only scripts that are inline or from its own origin. To allow an external origin, list it under `resourceDomains` in the `_meta` of the content entry that your `registerAppResource` callback returns (JavaScript MCP Apps SDK, `@modelcontextprotocol/ext-apps` 1.x):

```js
_meta: { ui: { csp: { resourceDomains: ['https://unpkg.com'] } } },
```

Without that line, the import of `App`, the SDK's browser client, from `unpkg.com` is blocked. The CDN setup comes from the MCP Apps quickstart. For production, serve the client script from your own origin or bundle it into the HTML, and list only that origin in `resourceDomains`.